**Can I parse the 404 body from the Compliance API's Security posture endpoint to tell a typo in my URL from an org that has the feature turned off?**

The body won't distinguish them. Every 404 from this endpoint has the same body, and a request to a path that doesn't exist returns that body too. A mistyped URL, a wrong `organization_id` and a disabled Security posture page all look alike, so you have to check those causes yourself.

Two handling rules apply. Don't retry a 404 at once. And don't record the organization as clean, because a 404 does not mean it has no failed controls; your job received no results for it, and should log it that way.